`budget_tokens` belongs to extended thinking, the manual thinking mode found on earlier Claude models. Claude Sonnet 5 is listed with a different mode, adaptive thinking. The contrast lies in who sets the amount: extended thinking relies on a budget given by hand, whereas adaptive thinking has Claude Sonnet 5 decide how much to think, with the `effort` parameter steering that decision.